A mistyped problem filename does not get treated as a mathematics problem when it plainly looks like a path. If the text is one line with a .md, .txt or .tex ending, or one space-free token holding "/" or "\", and nothing exists there, Claude is instructed to give the absolute path it checked, mention that the full problem may be written out after the command, and halt. This instruction comes from `/math-proof:siege` in the math-proof plugin for Claude Code.